**The term "untrusted input" in Managed Agents security**

"Untrusted input" is the Claude Managed Agents (beta) name for any text that a person outside your team is able to write. The category takes in webpages, search results, support tickets, emails, repository files, uploads and MCP server results. It also covers custom tool results that carry outside text, and end-user messages that your application relays into the session. Such text can tell the agent to use a powerful tool it holds, such as `bash` or a tool that sends data. Whenever an agent reads any of these, review which tools and credentials it has been given.